**I audit Rust dependency trees for a living, and I've found a vulnerability in a third-party crate that the `anthropic` crate depends on. Do I report it to Anthropic, since it affects their SDK?**

Report it to the upstream maintainer of that dependency. The security policy of the Anthropic SDK for Rust applies to the code in the anthropics/anthropic-sdk-rust repository itself, and it says vulnerabilities in third-party dependencies should go to whoever maintains them upstream. Anthropic does add that it appreciates a heads-up if you believe the vulnerability affects this project. In your case, where you think the SDK is affected, the upstream maintainer gets the report and Anthropic would welcome a note as well.